**`description` on a custom tool**

`description` is an optional string on a custom tool (`BetaTool`) in the Claude beta Messages API that says what the tool does. Anthropic's beta Messages API reference advises making it as detailed as possible, stating that the more information the model has about what the tool is and how to use it, the better it will perform. The reference adds that natural language descriptions can reinforce important aspects of the tool's input JSON schema.

```json
{
  "name": "lookup_order",
  "description": "Finds one order by its ID. The order_id value is required.",
  "input_schema": {
    "type": "object",
    "properties": {"order_id": {"type": "string"}},
    "required": ["order_id"]
  }
}
```